**Q: Can a finished fraud-detection run from `anthropics/healthcare` help us find new things to screen for?**

It can, through the skill's eighth and last step, called "Close the loop". The step is optional. It points Claude to a companion file in the skill's folder:

```
${CLAUDE_PLUGIN_ROOT}/skills/fraud-detection/PROPOSE-DETECTORS.md
```

Following `PROPOSE-DETECTORS.md`, Claude mines the run for two things. The first is new detector candidates; in Anthropic's skill, detectors are the deterministic modules that screen Medicare and Medicaid claims. The second is payer-specific adjudicate-time checks, meaning checks applied during Adjudicate, the workflow stage where agents review findings that require judgment.